**Writing user-facing messages for Claude Tag lookup results**

Internal tools often let staff paste Slack IDs and check whether a channel or workspace is known to Claude Tag. The message shown afterward should claim no more than the Claude Tag API (beta, Claude Enterprise organizations only) actually established. The guidance assumes a call to List Slack Workspaces or List Slack Channels with every Slack ID parameter supplied.

| API result | Avoid | Prefer |
| --- | --- | --- |
| One item | "Claude is on here." | "This is set up in Claude Tag." |
| Empty list | "This channel doesn't exist." | "Not set up under these IDs. If the channel is shared with the whole Enterprise Grid, it might be stored under the Grid's ID." |
| `404` | "Invalid workspace ID." | "This workspace isn't owned by our organization, or it is a Grid workspace that isn't set up." |

Three platform rules explain the wording.

"Set up" means only that Claude Tag holds a settings record. That record is what gives the channel or workspace an API ID and a place in the lists. Ownership is a different matter: it lasts while the connection that an organization owner made in claude.ai stays active.

A `404` can't tell a typo from someone else's workspace. The API responds identically for a channel or workspace that the organization doesn't own and for one that doesn't exist, so a message naming either cause alone is a guess.

Enterprise Grids add a further cause. Connecting a single workspace sets it up, but connecting a Grid sets up no more than 200 of its workspaces, and does so shortly after the connection is made. A lookup for a Grid workspace still without a record also returns `404`.